**`defer_tool_call()` as a confirmation gate for `delete_file`**

`runner.defer_tool_call()` lets an eagerly streaming Anthropic Python SDK tool runner hold a risky tool until it is approved. The code watches for a `content_block_start` event whose block is a `tool_use` named `delete_file` and defers it. After the stream ends, `confirm`, the application's own check, receives the held calls. Here `break` means the held call never runs.

```python
runner = client.beta.messages.tool_runner(
    max_tokens=1024,
    model="claude-sonnet-5-6",
    tools=[list_files, delete_file],
    messages=[{"role": "user", "content": "Clean up the log files in /tmp/demo."}],
    stream=True,
    run_tools_eagerly=True,
)
for stream in runner:
    for event in stream:
        if event.type == "content_block_start" and event.content_block.type == "tool_use":
            if event.content_block.name == "delete_file":
                runner.defer_tool_call(event.content_block)

    held = runner.deferred_tool_calls
    if held and not confirm(held):
        break
```